Having accepted that a diagonal layout performs badly, a graduate teaching assistant writing a solution key needs an actual recipe for scattering one forbidden cell per row and per column on an n by n grid.

The math-olympiad skill offers one under "What to try" in its "spread vs cluster" pattern, found in `known_constructions.md` in the GitHub repository anthropics/claude-plugins-official. It has three steps. First, partition into √n groups. Second, assign each group to a residue class mod √n, meaning the set of positions that leave the same remainder when divided by √n. Third, within each group, place the elements in reverse order. The stated effect is that any contiguous block of √n rows or columns has its forbidden positions spread across all residue classes. The skill presents this as something to try for one-per-row/one-per-column problems, so the assistant still has to prove that it is optimal for her problem.